**Why would anyone learn to code the Claude agent loop manually if Anthropic's SDK has a helper for it?**

Coding it yourself puts the whole tool-use protocol in front of you. You check `stop_reason` for `"tool_use"`, read `tool_use` blocks to see what Claude wants run, write `tool_result` blocks with the output, match each `tool_use_id` to the request's `id`, and set `is_error` when a tool fails. The helper, called the tool runner (`client.beta.messages.tool_runner()` in Python's beta namespace, `client.Beta.Messages.NewToolRunner()` in Go), repeats the cycle of calling the API, running tools and appending results on your behalf, with error wrapping and result formatting handled internally. Anthropic's "Build a tool-using agent" tutorial takes both routes in order: the manual loop first, the runner last.